**A conversation about mining old notes with Claude Cowork**

Two colleagues met over coffee. Priya uses Claude on a personal Max plan, and Tom uses it through his company's Enterprise plan.

Priya explained that she had years of research files and journal entries she never reread. Tom suggested Claude Cowork, the agentic side of Claude that works through multi-step tasks on paid plans. One of its uses, he said, is personal knowledge synthesis: Claude analyzes your notes, journals, or research files and surfaces patterns, themes, and connections you might have overlooked.

"Do I have to sit and watch it?" Priya asked.

Tom said that a session in the cloud carries on in the background, and that she could open it from any surface to check progress. She could start at her desk and look in later from Claude Mobile, which her Max plan includes for Cowork.

Priya wondered about her usage limits. Tom confirmed that a job with many steps uses more than a quick question does. If she ran into limits fast, she should fold related requests into one task, such as finding themes and summarizing them together. Unrelated work belonged in a new conversation, and Settings > Usage would show where she stood.

Last, she asked where to send ideas for improving Cowork. On Free, Pro, Max, and Ultra plans, Tom said, the feedback button in the app is the way to do it. His own app shows no such button, because Team and Enterprise users go through their organization admin or their Anthropic Contact.